`request_options: {timeout: 5}` gives a single Claude API call a five-second timeout in the Anthropic Ruby SDK. The number is in seconds and belongs to that call only. When the time runs out, the error the SDK raises is `Anthropic::Errors::APITimeoutError`. Keep in mind that timed-out requests are retried by default.

```ruby
anthropic = Anthropic::Client.new
anthropic.messages.create(
  max_tokens: 1024,
  messages: [{role: "user", content: "Hello, Claude"}],
  model: :"claude-opus-5-6",
  request_options: {timeout: 5}
)
```